**What Claude Code uses to navigate code**

Claude Code works with two things in place of a codebase index: a system prompt and a series of tools. The system prompt is the set of standing instructions given to the model, and the tools are actions it can call. With these tools Claude Code navigates a codebase on command. One example is a search tool, which it uses to look through the code when it has to understand part of a project.